**Can I trust `each_with_index` on batch results?**

*In my small tests, Claude API Message Batch results came back in the order I sent them, so I index into my questions array by position. Safe to ship? Ruby SDK.*

Don't ship that. Entries from `results_streaming` arrive in any order, and a test that happened to line up is no guarantee. The dependable link is `custom_id`, the label you set on each request, which comes back as `entry.custom_id`. Key the results by it:

```ruby
by_id = {}
client.messages.batches.results_streaming(batch.id).each do |entry|
  by_id[entry.custom_id] = entry.result
end

by_id["request-1"] # the result for the request labeled "request-1"
```

When building the `requests:` array for `client.messages.batches.create`, choose `custom_id` values you can map back to your questions, then look results up by label.